**Q: What is `allowed_ips` in the MCP tunnel Helm values, and when would I actually need it?**

The full key is `gateway.config.upstream.allowed_ips`, and it is used for upstream IP validation of the MCP servers your routes point to. It matters when routes in `gateway.config.routes` target in-cluster Kubernetes Services. Some managed Kubernetes distributions allocate the Service CIDR, the address range assigned to Services, outside the standard private ranges.

If your routes go to in-cluster Services, check which range your cluster uses, and add `gateway.config.upstream.allowed_ips` to `values.yaml` while you configure the routes. This applies to Anthropic's Helm chart for MCP tunnels on Claude Platform, which are in research preview.